**Q:** My request would have seven `group_by[]` entries: project, model, and five tags. I thought five was the maximum. Will it fail?

**A:** Not on that count. The Usage and Cost Analytics API does cap `group_by` at five dimensions, but project tags don't count toward the cap. `claude_project_id` does, so your request uses two of the five: `claude_project_id` and `model`. The tags have their own ceiling in this beta (header `analytics-usage-cost-2026-08-24`), which is up to 5 when `time_bucket_width` is `1d` or unset. Because `model` is in the grouping, the request also needs `ending_at`, a range of no more than 3 days, and daily or unset buckets. Miss one of those and you get a `400` error.